**Design note: one email value stays out of the settings file on self-hosted Claude Managed Agents**

Self-hosted Claude Managed Agents, which is available on request through an Anthropic account team, sends risk detection email through an SMTP server that you supply. Risk detection is the feature that emails you when a daily check finds new high-risk sessions and when it pauses an agent. This note records where our deployment keeps each email value.

*Placement.* On both Docker Compose and Kubernetes, the email settings belong in the server's settings file, with a single exception. The SMTP password, `mail.password`, is environment-only, so we supply it as `CMA_MAIL__PASSWORD` in the server's environment and never write it in the YAML.

*The minimum set.* `mail.host`, `mail.from` and `mail.recipients` are required, and none of them has a default. Once any `mail` setting other than the password is present, the server refuses to start unless all three are there. We therefore add them in one change, and we never merge a partial `mail` section.

*Sign-in.* `mail.username` (`CMA_MAIL__USERNAME`) names the account that the server uses to sign in to the SMTP server, and it has no default. The username and `mail.password` are set together or both omitted. With just one of them, the server can't send email, and in some cases it also doesn't start. Since the username is in the file and the password is in the environment, every change to one needs a check of the other.

*Links.* `console.url` (`CMA_CONSOLE__URL`) holds the address where people open the console on the server. Alerts link to it. It has no default, and alerts carry no link when it is missing, so we set it:

```yaml
mail:
  host: smtp.example.com
  from: cma-server@example.com
  recipients:
    - alerts@example.com
  username: mailer
console:
  url: https://cma.example.com
```